The `bar-prep-questions` skill in Anthropic's claude-for-legal repository (Law Student plugin) sets a format for Claude's explanation when the majority or Uniform Bar Exam (UBE) rule and the student's jurisdiction's rule give different answers. The split must be stated explicitly in five parts: the correct answer, why it is right under the UBE/majority rule, a divergence block, an "On the bar exam" note, and a one-line "Rule to remember". The divergence block reads:

```markdown
**Your jurisdiction (CA) diverges:** Under [California Evidence Code § X / CRPC Rule Y / CA Penal Code § Z], the rule is [jurisdiction-specific rule]. Under that rule, the answer would be [A/B/C/D].
```